**The `span.outcome_evaluation_*` events in Claude Managed Agents**

`span.outcome_evaluation_start`, `span.outcome_evaluation_ongoing` and `span.outcome_evaluation_end` report grader progress in outcome-oriented Claude Managed Agents sessions. An outcome is set with the client-sent event `user.define_outcome`, which starts a rubric-graded iterate loop. The three events share the `span.*` namespace with the model request events, and their suffixes name the stage of the evaluation: start, ongoing and end.